Hobbyists use a 3D-printing helper to estimate filament, and a form field displays whatever figure Claude Sonnet 5.6 returns. The prompt states the problem and ends with "Reply with just the number." Now and then the figure is wrong.

Order matters here. When a question asks Claude Sonnet 5.6 for only a number, the model might miscalculate unless the instruction comes before the question in the user message. The developer moves the instruction to the front of the Claude API user message:

```json
{
  "role": "user",
  "content": [
    { "type": "text", "text": "Reply with just the number, in grams." },
    { "type": "text", "text": "Each bracket uses 37 grams of filament. How much do 24 brackets use?" }
  ]
}
```

Both parts sit in the same user message, with the instruction first and the question second. This guidance is stated for Claude Sonnet 5.6.